**Full window, full budget, or simply finished**

A request to `claude-opus-5-6` for up to 20000 output tokens can end in one of three ways: the context window fills up, the requested token count is produced in full, or the answer completes by itself. Python code distinguishes them by matching on the response's `stop_reason`. The first gives `model_context_window_exceeded`, the second gives `max_tokens`, and the third falls to the wildcard case. The generated token count is in `response.usage.output_tokens`.

```python
response = client.beta.messages.create(
    model="claude-opus-5-6",
    messages=[{"role": "user", "content": prompt}],
    max_tokens=20000,
)
match response.stop_reason:
    case "model_context_window_exceeded":
        ending = "context limit reached"
    case "max_tokens":
        ending = "max_tokens reached"
    case _:
        ending = "natural completion"
print(response.usage.output_tokens, ending)
```